Can Aziz leaves an MCP connection open over lunch. When he returns, the HTTP session has expired. He has written a wrapper that reconnects before every command, just to avoid this kind of surprise.

With `mcpdo`, the experimental client from `@modelcontextprotocol/inspector`, the wrapper is unnecessary, because connections self-heal. When the transport has dropped, whether an HTTP session expired or a stdio child process exited, the next command re-dials it transparently using the stored credentials. Can simply runs his command:

```bash
mcpdo @my-server tools/list
```

One case needs his action. If `mcpdo` returns an `auth_required` error, he has to connect again himself:

```bash
mcpdo connect my-server
```

Any other dropped transport is restored on next use without a manual reconnect.